The weekly-brief command belongs to the Common Room plugin, a partner-built plugin in Anthropic's knowledge-work-plugins GitHub repository. It lives at `partner-built/common-room/commands/weekly-brief.md` and generates a weekly prep briefing from two inputs: the user's calendar and Common Room data. The plugin connects Claude to Common Room's MCP server. The command's frontmatter states its job in one line:

```yaml
description: Generate a weekly prep briefing from your calendar and Common Room
```